Ingrid administers developer laptops. She pushed out a configuration meant to cap how many helper agents Claude Code runs at once, and one engineer reports that the cap seems wrong on his machine. She suspects a typo in one of the values but doesn't know which.

The diagnostic command `claude doctor` is the place to look. Claude Code 2.1.359, released on January 5, 2027, improved it to name an invalid value of either of two variables:

- `CLAUDE_CODE_MAX_CONCURRENT_SUBAGENTS`
- `CLAUDE_CODE_WORKFLOW_MAX_CONCURRENT_AGENTS`

She asks the engineer to run two commands, the first to show the installed version and the second to check the setup:

```bash
claude --version
claude doctor
```

If one of the two values is invalid, `claude doctor` names it, and Ingrid corrects that entry in her configuration.